All requests from a crossword-hint service began failing right after its model ID became `claude-sonnet-5-6`. The service limits reasoning to a set number of tokens with `thinking: {"type": "enabled", "budget_tokens": N}`, and the Claude API now answers with a 400 error:

```text
"thinking.type.enabled" is not supported for this model. Use "thinking.type.adaptive" and "output_config.effort" to control thinking behavior.
```

Claude Sonnet 5.6 has no thinking budgets, whatever number is given. It accepts only adaptive thinking, where the model decides when and how much to think, and effort is the only request parameter that controls the amount.

The service should send `thinking: {"type": "adaptive"}` or omit the field, remove `budget_tokens`, and set `effort` in `output_config`. Budgets don't map to levels in a fixed way, so `medium` is the place to start testing.